BWG Global Research is a plugin listed in the Claude Marketplace on claude.com, at claude.com/marketplace/plugins/bwg-global-research. The listing carries an "Add to Claude" button, through which the plugin can be added to Claude. Its tagline reads "Primary Research & Data. Actionable Intelligence." BWG describes the plugin as a way for investors to reach its proprietary primary research from within their AI tools.